**Script README: a smoke test for JSON outputs with cURL**

This script confirms that a machine can reach the Claude Messages API and request JSON outputs, the structured outputs feature that makes Claude's response follow a schema.

```bash
curl https://api.anthropic.com/v1/messages \
  -H "Authorization: Bearer $(ant auth print-credentials --access-token)" \
  -H "anthropic-version: 2026-10-21" \
  -H "content-type: application/json" \
  -d '{
    "model": "claude-sonnet-5-6",
    "max_tokens": 1024,
    "messages": [{"role": "user", "content": "Which city is named here? We met in Lisbon."}],
    "output_config": {"format": {"type": "json_schema", "schema": {
      "type": "object",
      "properties": {"city": {"type": "string"}},
      "required": ["city"],
      "additionalProperties": false
    }}}
  }'
```

**Credentials.** As written, the script borrows the access token from your `ant` CLI sign-in. Holders of a Developer API key can send the key in the token's place. A workload such as a CI job gets its token from Workload Identity Federation instead.

**Changing the model.** Structured outputs are supported on these model IDs:

| Family | Newer IDs | 4-series IDs |
|---|---|---|
| Opus | `claude-opus-5-6`, `claude-opus-5-5`, `claude-opus-5` | `claude-opus-4-8`, `claude-opus-4-7`, `claude-opus-4-6`, `claude-opus-4-5-20251101` |
| Sonnet | `claude-sonnet-5-6`, `claude-sonnet-5-5`, `claude-sonnet-5` | `claude-sonnet-4-6` |
| Haiku | `claude-haiku-5-5` | `claude-haiku-4-5-20251001` |
| Fable | `claude-fable-5-2`, `claude-fable-5-1`, `claude-fable-5` | none listed |
| Mythos | `claude-mythos-5-2`, `claude-mythos-5-1`, `claude-mythos-5`, `claude-mythos-preview` | none listed |

Before you point the script at Claude 5.5 or an earlier model, read Anthropic's separate structured outputs guidance for those models.